Kenji builds internal tools at a fintech startup and wants to check whether his workspace is covered by the access Anthropic approved for the company. A coworker described the settings screen to him, but he cannot find it in his own Claude Console account.

His role is the likely reason. A grant is the program access that Anthropic issues to an organization, for example for the Cyber Verification Program, and in the Claude Console only an organization Admin can view or manage grants. Every other role is shut out of both viewing and managing them. Since Kenji is not an Admin, he should ask one to look. That person signs in to the Console, goes to Organization settings > Programs, selects the program and reads the status of Kenji's workspace in the Workspaces table.